Claude 3.5 Sonnet and Claude 3.5 Haiku filled different roles at Cox Automotive, according to Anthropic's case study. The company could select Claude 3.5 Sonnet for complex tasks that required deeper comprehension, such as analyzing its internal data catalog and generating detailed descriptions of dataset tables and columns. It used Claude 3.5 Haiku for high-volume, rapid-response scenarios. Having both let Cox Automotive balance performance and cost across its automotive use cases.